Thirty days of data retention is required for one group of models on Claude in Microsoft Foundry, with a single exception: customers who qualify to use those models with zero data retention. Anyone who needs zero data retention should ask their account team whether they qualify. The group is called Covered Models, and Claude Opus 5.6 (`claude-opus-5-6`) is among them.